An uninstrumented internal cron job, running during the same period, turned out to be behind a load issue that had looked like a customer's doing because the customer's calls were failing. Claude found it thanks to its access to many other data sources. In Anthropic's November 2026 Claude Tag guide for startups, this is called the biggest "wow!" moment at NavigateAI, according to its head of engineering, Mike Chen.